**Original request had no `thinking` key. Will adding one to the retry count as a mismatch?**

*My wrapper for the Claude API sets thinking to disabled on fallback calls. The refused call simply omitted it.*

That addition is permitted. In the fallback credit beta, `thinking` normally has to match between the refused request and the retry that redeems the token. When the refused request omitted it, the retry may send this:

```json
{"thinking": {"type": "disabled"}}
```

There is one exception. A token from a request with `server-side-fallback-2026-07-01` lets a retry drop a field whose value the fallback model rejects, such as `output_config.effort` or `output_config.task_budget`. If your retry drops a field under that rule, it can't also send the disabled value, so leave `thinking` out as the original did.